MagicSchool, a Claude-powered AI copilot for K-12 educators and students, is linked to results from two districts in Anthropic's case study. Aurora Public Schools in Colorado reported significant advancements in state performance ratings, and the schools showing the greatest improvements had high concentrations of MagicSchool users. A large district partner in South Carolina declared MagicSchool "the single most powerful tool that's ever been launched in our district."